**Q: Am I right that a read-only Zoom scope is enough to get the download link for a data request file, without asking for write access?**

Yes. The Zoom Account classic OAuth scope `data_request:read:admin` "Allows viewing and downloading data request information", according to the classic scopes reference in the Zoom plugin for Claude (anthropics/knowledge-work-plugins), which draws on Zoom's developer docs. Three APIs are associated with it: Get download link for data access request file, List data request history, and List downloadable files for export data request. Fetching the link, reviewing past requests and seeing which files an export request produced all fall under this read scope. Creating or cancelling a request is not on its list; those APIs belong to `data_request:write:admin`.